**Q: Someone on my team made a calculator in Claude that's almost what I need. If I find it on Explore, am I stuck using it exactly the way they built it?**

No. Claude's Explore page, announced in beta on December 9, 2026, gives you two options for an artifact a coworker has shared, such as a dashboard or calculator. You can use it as is, or you can choose **Make your own**. That option gives you a private copy, which you can then change with Claude. So for a calculator that is close to what you want, Make your own lets you adjust your own copy of it. Explore's beta covers eligible Team and Enterprise plans.